A request to Claude Platform on AWS can return a 403 `permission_error` even though the caller's IAM policy grants the `aws-external-anthropic` actions it uses. The error message names the action that was denied, and it may belong to AWS STS. The gateway acts as the calling principal to fetch a JWT from STS for Anthropic, whether the caller signs with SigV4 or presents an API key. For that exchange to succeed, the principal needs both `sts:TagGetWebIdentityToken` and `sts:GetWebIdentityToken`.